**With `BetaLocalFilesystemMemoryTool`, do I need to create the memory folder or seed it with a file before the first run?**

Neither. `BetaLocalFilesystemMemoryTool`, the ready-made local-filesystem handler for Claude's memory tool in the Python and TypeScript SDKs, creates the memory root ahead of Claude's first call. When that first `view` of `/memories` arrives and nothing has been stored, it returns the usual list header and then exactly one line giving the size and path of the empty directory:

```text
Here're the files and directories up to 2 levels deep in {path}, excluding hidden items and node_modules:
{size}\t{path}
```

If you later write a handler of your own, keep the same principle: viewing `/memories` on an empty store is a normal request and shouldn't be treated as an error.